**Harness files and generated files in the Autonomous Coding Agent Demo**

The Autonomous Coding Agent Demo is a minimal harness for long-running autonomous coding with the Claude Agent SDK, found in the `autonomous-coding` folder of Anthropic's claude-quickstarts repository. An initializer agent and a coding agent can build complete applications over multiple sessions. Two sets of files are involved: those that ship with the harness and those that appear in the project directory after a run.

| Concern | In the harness | In the generated project |
|---|---|---|
| Specification | `prompts/app_spec.txt` | `app_spec.txt` (a copy) |
| Progress | `progress.py` (tracking utilities) | `claude-progress.txt` (session notes) |
| Security | `security.py` (bash command allowlist and validation) | `.claude_settings.json` (security settings) |
| Setup | `requirements.txt` (Python dependencies) | `init.sh` (environment setup script) |

Some files exist only in the harness. These are `autonomous_agent_demo.py` (main entry point), `agent.py` (agent session logic), `client.py` (Claude SDK client configuration) and `prompts.py` (prompt loading utilities). Two prompts also belong here: `prompts/initializer_prompt.md` for the first session and `prompts/coding_prompt.md` for continuation sessions.

The generated project has its own additions, namely the application code and `feature_list.json`, whose test cases are the source of truth.

Two customizations are made in the harness's `prompts/` folder. Editing `prompts/app_spec.txt` specifies a different application to build. The figure of 200 features is designed for comprehensive coverage, and lowering it in `prompts/initializer_prompt.md`, for example to 20-50 features, gives a quicker demo.